While trying out a new configuration, a platform engineer wants only a handful of rows about members' spending caps, not the full list for a large organization.

The `anthropic_beta_effective_spend_limits` data source in the Anthropic Terraform provider (public beta) takes three arguments, all optional: `max_items` (Number), `period` (List of String) and `user_ids` (List of String). The one he needs is `max_items`, the maximum number of items to fetch.

```hcl
data "anthropic_beta_effective_spend_limits" "sample" {
  max_items = 10
}
```

Setting the value to zero does not produce an empty result. When `max_items` is unset or 0, all items are fetched, so he can get the complete report later either by deleting the line or by writing `max_items = 0`.